During a Zoom SDK upgrade, calls can be renamed or deprecated, payloads can change, and behavior may need toggling. Each case has a matching response: an adapter wraps the renamed or deprecated call, a temporary compatibility mapping covers the payload change, and a feature flag handles the behavior toggle where one is needed. The SDK Upgrade Workflow in the Zoom plugin of anthropics/knowledge-work-plugins groups these measures under the name compatibility guards.